**SubsessionClient (Zoom Video SDK for Web)**

`SubsessionClient` manages subsessions in the Zoom Video SDK for Web. The Zoom plugin's API reference lists five methods. `createSubsessions` takes `names`, `openSubsessions` takes `rooms`, `closeAllSubsessions` closes them all, and `broadcast` sends out a message. The fifth, `getSubsessionList`, differs from the others in what it returns: an array of `Subsession` rather than `ExecutedResult`.

```
createSubsessions(names)  → ExecutedResult
openSubsessions(rooms)    → ExecutedResult
closeAllSubsessions()     → ExecutedResult
broadcast(message)        → ExecutedResult
getSubsessionList()       → Subsession[]
```